Daniel, a backend developer at a publishing house, can see the list of tunnels in his company's Claude Console and wants to add a new one for his project. He wonders whether he is missing a setting, since seeing them works fine.

The Claude Console separates viewing MCP tunnels from creating them. Viewing is granted widely: the User, Claude Code User, Limited Developer, Developer, and Billing roles can all view MCP tunnels. Creating MCP tunnels is a permission of the Admin role. Daniel's Developer role therefore explains what he sees, and there is nothing for him to fix on his side. He should ask one of the organization's Admins to create the MCP tunnel, and he can then view it with the role he already has.